Four model families support choosing an inference geography on Claude Platform on AWS, and Claude Mythos is not among them. The Sonnet versions covered are 4.6, 5, 5.5 and 5.6. For Opus they are 4.6, 4.7, 4.8, 5, 5.5 and 5.6, and for Fable they are 5, 5.1 and 5.2. Claude Haiku 5.5 completes the set. With any of these, Messages API requests and Managed Agents alike can use data residency through `inference_geo`.